A winery's learning scoreboard only ever inserts and updates rows, so its total of Claude course sign-ups never falls. One week the live list holds fewer records than the local table, and the cellar manager's entries are among those missing.

Claude Academy enrollments, which the Admin API lists at `GET /v1/organizations/academy/enrollments`, can be deleted. That happens in two cases: the member deletes their Claude Academy data, or the member deletes their Claude account. Deletion differs from leaving a course, which keeps the enrollment with a `status.type` of `withdrawn`. To stay accurate, the scoreboard can periodically read the full list and compare each enrollment's `id` with its own rows, removing those that no longer appear. Absence alone doesn't prove deletion, though, because the endpoint lists only current members' enrollments that count toward the organization.